**No normalization of `iss` in MCP clients**

The `iss` value, which names the issuer of an authorization response, reaches a Model Context Protocol (MCP) client in `application/x-www-form-urlencoded` form and is decoded first. After decoding, the 2026-07-28 authorization specification says the client MUST NOT apply any of these before comparing it with the recorded issuer:

- scheme or host case folding
- default-port elision
- trailing-slash normalization
- percent-encoding normalization

These are the normalizations of RFC 3986 Sections 6.2.2-6.2.3.